**Briefing for a new Claude Mythos 5.2 user: how to think about effort**

If you are starting with Claude Mythos 5.2, learn the effort advice for Claude Fable 5.2, because the same recommendations cover both models. Effort is the parameter that sets how many tokens Claude spends on a response. Claude Fable 5.2 is built for demanding reasoning and long-horizon agentic work, offers `low`, `medium`, `high`, `xhigh` and `max`, and uses `high` as its API default. Its adaptive thinking never switches off, which leaves effort as the main control for thinking depth, latency and cost.

**Begin at `high`.** Most of the capability gain has already arrived at that level. Above it, improvements are uneven and vary with the task.

**Move only on evidence.** Run an effort sweep, meaning the same evals at several levels, and do not reuse settings tuned for Claude Fable 5.1. Go up to `xhigh` for your hardest long-running coding and agentic work once you have measured a gain. Go down to `medium` or `low` wherever the evals show that quality holds.

**Keep `max` for two occasions.** One is measuring the model's ceiling. The other is the rare task where neither time nor tokens matter. At `max` these models optimize for capability without regard to token cost, running slower and costing more than at `xhigh`, frequently for just a small gain. Claude Sonnet 5.6 carries a related warning: `max` can use many more tokens for no gain there, so `high` and `xhigh` come first when `medium` isn't enough.

**Leave room for output.** On Claude Fable 5.2 and Claude Mythos 5.2, `max_tokens` is a hard limit on thinking and response text combined. Set it large at `high` effort and above.